An admin who runs into problems with Claude single sign-on (SSO) through Microsoft Entra ID, whether on a Team plan, an Enterprise plan, or a Console organization, should gather two things before asking for help. One is a screenshot showing the SAML configuration, and the other is the Entra tenant ID. Both go into the message sent to Claude's Support team.